An organization that ships Claude Code managed settings through MDM may find the file silently ignored, apart from the keys read from every source. This happens once the admin console sets any policy key at all, even just one. The cause is Claude Code's default order for managed sources: it looks at the admin console first and uses only the first source that supplies a policy key.